**Cloud sandbox in Claude Managed Agents**

A cloud sandbox is the recommended place for an agent's tools to run when securing a deployment of Claude Managed Agents (beta). With a cloud environment, Anthropic secures the sandbox. The alternative is a self-hosted sandbox, where you secure it and take responsibility for isolation and hardening. Pick the self-hosted option only when the agent's tools must run on infrastructure you control.